The agent detail is the innermost level of the progress view that `/workflows` opens in Claude Code for a dynamic workflow, a script orchestrating many subagents. It lists the agent's prompt, its recent tool calls, and its result, and each call is marked with a state such as still running or failed. If the agent keeps its own task list, that list appears too, with a status per task. `Enter` expands the detail: the prompt and result are then shown in full, and every listed call shows its input and the start of its result.